**Purchase agreement dates in integration-management**

The `integration-management` skill in Anthropic's claude-for-legal repository keeps key purchase agreement (PA) dates in a `pa_dates` block of its tracker: the Required Consents deadline, the expiry of rep survival, the escrow release and earn-out milestones. Every milestone has a measurement date and a payment date, and its owner is always finance, with legal tracking only the date.

```yaml
pa_dates:
  required_consents_deadline: "[YYYY-MM-DD — extract from PA]"
  rep_survival_expires: "[YYYY-MM-DD]"
  escrow_release: "[YYYY-MM-DD or null]"
  earnout_milestones:
    - description: "[milestone]"
      measurement_date: "[YYYY-MM-DD]"
      payment_date: "[YYYY-MM-DD]"
      owner: "finance"   # always finance — legal tracks date only
```